**A client said my generated homepage "screams AI." I can't name what's wrong. Is there a list of tells I can hand the model?**

Yes. Users call that look "AI slop," and a short system-prompt directive steers Claude Sonnet 5 away from it:

```text
<frontend_aesthetics>
NEVER use generic AI-generated aesthetics like overused font families (Inter, Roboto, Arial, system fonts), cliched color schemes (particularly purple gradients on white or dark backgrounds), predictable layouts and component patterns, and cookie-cutter design that lacks context-specific character. Use unique fonts, cohesive colors and themes, and animations for effects and micro-interactions.
</frontend_aesthetics>
```

The first sentence is your list of tells: worn-out fonts, cliched colors, predictable layouts and components, and design with no context-specific character. The second tells Claude Sonnet 5 what to use in their place, namely distinctive fonts, colors and themes that hang together, and animation for effects and small interactions.